**I thought reconnecting to a Claude Managed Agents thread stream would give me everything the subagent did earlier. It doesn't. How do I fetch the history in Python?**

Use the list call, because thread streams don't replay earlier events. In Claude Managed Agents (beta), a session thread holds one agent's activity within a multiagent session, and listing its events returns the complete history. In the Python SDK:

```python
for event in client.beta.sessions.threads.events.list(
    thread.id,
    session_id=session.id,
):
    print(f"[{event.type}] {event.processed_at}")
```

Pass the thread's ID as the first argument and the session's ID as `session_id`, then iterate over the result. This loop prints two fields of every event, `type` and `processed_at`. Listing suits after-the-fact investigation of a specific agent's reasoning and tool calls, while streaming suits watching new activity.